# A conversation about choosing a prompt cache duration on Claude Opus 4.8

*Two developers are looking at a support bot on the Claude API that resends a long product manual with every message.*

**Priya:** We pay full input price for the manual on every call. What does prompt caching change?

**Tomás:** The API reuses the part of the prompt it already processed, whether that is a system prompt, a document or chat history, so cost and latency both drop. We pay once for the write that stores the manual, then for a read, also called a hit, on each later request that retrieves it.

**Priya:** And the write costs more than plain input?

**Tomás:** Yes. It is 1.25x the base input price for a cache valid 5 minutes, and 2x for one valid an hour. Reads run from 0.025x to 0.1x depending on the model, and they have the same duration as the preceding write. Opus 4.8 has a $5 base per million tokens, so the writes are $6.25 and $10, and a read at 0.1x is $0.50.

**Priya:** When do we come out ahead?

**Tomás:** Per million cached tokens, two uncached calls cost $10. A 5-minute write plus one read is $6.75, so one read already saves money. A 1-hour write plus one read is $10.50, slightly more than uncached. With a second read it is $11 against $15, so the hour-long cache saves after two reads.

**Priya:** Does caching still count for our nightly jobs on the Batch API?

**Tomás:** It does. The cache multipliers stack with the Batch API discount. They also stack with the 1.1x data residency multiplier for US-only inference, which would turn that $0.50 read into $0.55.